Leah spends her summer at a small firm. A file on her desk raises the same doctrine she struggled with last semester, and she thinks about copying the client's story into her study assistant to work it through.

The law-student plugin from Anthropic's claude-for-legal repository warns against exactly this. During setup, the cold-start-interview skill tells Claude to give law students and recent graduates a one-time reminder: "Don't paste real client facts into this plugin."

The reasoning is about what kind of activity it is. If someone in a clinic, externship or summer job finds that a study question touches a real matter, the skill treats that as a supervised-practice situation, not study, and says to stop. It gives two routes instead. Leah can use her clinic's or job's approved workflow, or she can talk to her supervising attorney.